Two hundred titles were left out of the spreadsheet export, and a board-game catalog's developer notices only after sending the rest to Claude for rule summaries. She looks for a way to append the missing games to the running job and fix a typo in the prompt.

The job is a Message Batch, a set of Messages requests that the Message Batches API processes asynchronously. A submitted batch can't be modified in any way. To change it, she cancels the batch and submits a new one with the corrected requests. In the Python SDK:

```python
client = anthropic.Anthropic()

message_batch = client.messages.batches.cancel(
    "msgbatch_01HkcTjaV5uDC8jWR4ZsDV8d",
)
print(message_batch)
```

Cancellation might not take effect immediately. The batch's `processing_status` first reads `canceling` and later becomes `ended`, so she polls until it is final. The canceled batch might hold partial results for requests that were processed before the cancellation.